The Claude Opus upgrade ladder moved cost per solved task down and then up on Anthropic's 478-problem SWE-bench Pro subset. Every model ran at its shipped defaults and was priced as a Claude Platform customer is billed. From Claude Opus 4.7 to Claude Opus 4.8, with one run each, the solve rate stayed the same and cost per solved task fell 14%. From Opus 4.8 to Claude Opus 5, which had two runs, the share of solved tasks rose 12 points and cost per solved task rose 21%. Scores on this subset are not comparable to the public leaderboard.